"Where did our uploads go?" asks a developer at an architecture firm. Her drawing-review tool had stored reference files and run batches through the Claude API. The firm has just subscribed to Claude Models on Google Cloud (Anthropic managed), the Anthropic-operated Claude API billed through Google Cloud Marketplace, and the tool finds none of that material through the new client.

Nothing was lost. Setup for this platform creates a new Anthropic organization, separate from any that the company already has. Files, skills, batches and Managed Agents resources stay in the old organization. Workspaces and Console settings don't carry over either. She therefore can't count on the earlier resources from the new client, and she needs a workspace ID from the new organization. It starts with `wrkspc_`, appears in the Claude Console under Settings > Workspaces, and goes in `ANTHROPIC_GOOGLE_CLOUD_WORKSPACE_ID`.